A hotel chain's review dashboard asks Claude to "analyze this review and return JSON." The results parse, but one reply labels the mood "mixed," another "unhappy," and follow-up tasks are sometimes strings and sometimes objects. The dashboard's filters cannot group them.

A prompt pattern for the Claude API addresses this: name every key, and put its allowed values or its type beside it.

```text
Analyze this feedback and output in JSON format with keys: "sentiment" (positive/negative/neutral), "key_issues" (list), and "action_items" (list of dicts with "team" and "task").
```

Each parenthesis does a specific job. The first limits `"sentiment"` to three values. The second makes `"key_issues"` a list. The third says each entry in `"action_items"` is a dict holding `"team"` and `"task"`.

This is a prompting technique. Where the JSON has to follow a schema, Claude Platform recommends its structured outputs feature instead, unless more flexibility is needed than a schema allows.